**Q: Isn't there just one switch for Artifacts in Claude Desktop on 3P?**

There are several. In Claude Desktop on 3P (third-party deployments), `artifactsEnabled` is the managed-configuration key named "Allow Artifacts", and related features have keys of their own. Live Artifacts use `liveArtifactsEnabled` ("Allow Live Artifacts"), Design uses `artifactsDesignEnabled` ("Allow Design"), and Slides uses `artifactsSlidesEnabled` ("Allow Slides"). Design systems have two keys with similar names: `artifactsDesignSystemsEnabled` is "Allow design systems" in the app, while `artifactsDesignSystemPlugins` is simply "Design systems". All six belong to the Capabilities category, and every one of them also works with the Admin Console.